**409 Conflict when creating a Zoom user**

409 Conflict is one of the common errors listed in the Zoom plugin's "User and Meeting Creation Chain" guide (anthropics/knowledge-work-plugins repository). According to the guide, a 409 on Zoom user creation means the user's email already exists. It gives two fixes: use the existing user, or submit a different email address. In the guide's flow, user creation is the first step, a `POST /users` call made before any meeting is scheduled.